The gotchas.md file of the tax-season-organizer skill, part of Anthropic's small-business plugin, treats applying a federal bracket rate such as 22% to gross revenue as a bad pattern and labels the result "wildly wrong." Its good pattern applies the bracket rate to net profit, meaning revenue minus expenses, and only after the self-employment (SE) tax deduction has been subtracted from that profit.